Thirty dollars per user per month, with no fewer than five seats: those were the launch terms Anthropic set on May 1, 2024 for its new plan aimed at teams using Claude. A group signing up at that time needed at least five seats, each billed monthly at $30. The plan carrying this price and seat minimum was the Claude Team plan, introduced on the same day as the Claude iOS app.